**Why not keep going when step two of a batch breaks?**

I've written job runners for years, and continue-on-error is my default. With the Claude API's `computer_toolset_20260801`, one turn held `key`, `left_click`, `type` and `screenshot`. The click failed. Can I still run the last two?

**Answer:** No. Several computer calls in one turn form a batch action, and the first failure halts it. Claude planned the later calls assuming that the earlier ones succeeded, so the `type` was meant to follow a click that never happened. Report the click's real error, leave `type` and `screenshot` unexecuted, and still answer both of them. In Python, each skipped block gets this result:

```python
result = {
    "type": "tool_result",
    "tool_use_id": block.id,
    "toolset_name": "computer",
    "content": "Not executed: an earlier computer action in this turn failed.",
    "is_error": True,
}
```